**Q: What event values and patterns show up in the example table for `/hookify:list`?**

The sample table in the `/hookify:list` command, from the hookify plugin in Anthropic's claude-plugins-official repository, illustrates three event values: `bash`, `file` and `stop`. Each is paired with a regex (regular expression) pattern. The bash rule uses `rm\s+-rf`, the file rule uses `console\.log\(`, and the stop rule uses `.*`. In the sample, the first two rules are enabled and the third is disabled:

```
| Name | Enabled | Event | Pattern | File |
|---|---|---|---|---|
| warn-dangerous-rm | ✅ Yes | bash | rm\s+-rf | hookify.dangerous-rm.local.md |
| warn-console-log | ✅ Yes | file | console\.log\( | hookify.console-log.local.md |
| check-tests | ❌ No | stop | .* | hookify.require-tests.local.md |
```